`anthropic.BetaManagedAgentsAgentToolUseEvent` is one of five `case` types in the Go streaming pattern for Claude Managed Agents (Anthropic Go SDK, beta namespace). The switch runs on `current.AsAny().(type)`, where `current` is the event from `stream.Current()`. Besides tool use, it handles agent messages, the session going idle, session errors and termination. All five types belong to the `anthropic` package.

```go
switch event := current.AsAny().(type) {
case anthropic.BetaManagedAgentsAgentMessageEvent:
    for _, block := range event.Content {
        fmt.Print(block.Text)
    }
case anthropic.BetaManagedAgentsAgentToolUseEvent:
    fmt.Println(event.Name)
case anthropic.BetaManagedAgentsSessionStatusIdleEvent:
    fmt.Println(event.StopReason.Type)
case anthropic.BetaManagedAgentsSessionErrorEvent:
    fmt.Println(event.Error.Message)
case anthropic.BetaManagedAgentsSessionStatusTerminatedEvent:
    fmt.Println("terminated")
}
```